A maximum line length of 100 characters, 4-space indentation in Python and 2-space indentation in JavaScript/TypeScript are three figures from a sample coding standard in Anthropic's anthropics/claude-plugins-official repository. The same list asks for K&R-style braces, with the opening brace on the same line, and for a space after commas and around operators. These are the formatting rules of the `code-standards` skill in the example `code-quality` plugin, part of the plugin-structure skill of plugin-dev.